The demand-intake skill, in the litigation-legal plugin of Anthropic's claude-for-legal repository, takes the position that drafting is downstream and the value of a demand letter lies in the pre-writing. It describes that work as "forcing the questions a careless letter skips": leverage, BATNA (best alternative to a negotiated agreement), downside tolerance, privilege filters and the actual audience. In the skill's view, sending a letter without considering these is worse than sending none.